For a year, a homebrewing advisor has condensed its own chats: a separate call with a custom prompt produces a recap, and the recap replaces the entire history. The team now considers leaving the last few exchanges intact.

Running your own summarizer is a valid alternative to compaction, the Claude API's beta server-side summarization. The developer writes the summarization call, its prompt and the history rewrite, then sends the summary as a message of their own. No beta header or parameter is involved. Such code can keep recent turns word for word and can run in the background.

The planned change has a catch. On models with preserved thinking, the thinking in kept turns fails the prefix check. A custom summarizer fits when it already exists and replaces the whole history. To keep recent turns with their thinking, compaction on demand supports that under certain conditions.